`created_at[gte]`, sent with `order=asc`, is the filter for polling Safety Notices at `GET /v1/compliance/review/notices` in Anthropic's Safety Cases API, a beta part of the Compliance API. Safety Notices are Anthropic's messages about Safety Cases or the organization. They never change, have no `updated_at`, and have no `order_by`. After each run, store the largest `created_at` you have read. Results can repeat, so match notices by `id`, and read every page of the list.